Yield forecasts for a proposed wind farm take many minutes, and an energy analyst's Python agent chats with Claude throughout. One overloaded-API error ended the program and discarded a nearly finished forecast.

The forecast is an async tool call on the Claude Messages API, answered first with `status: "running"`. The application runs the work, so an ended loop can take the work with it. By default, the SDK client retries a failed request 2 times. Anthropic's example Python async tool loop configures its client for up to 10 retries, so a short overload doesn't end the loop while a call is running.

Those 10 retries usually take under a minute, or longer if the API says how long to wait. If the last one fails, or the SDK doesn't retry the error, the loop still ends and its `finally` block stops the running work.